Priya administers Slack for a furniture retailer. While skimming the audit log, she notices that Claude entered #store-openings with the inviter left blank, and she starts drafting a bug report.

The report isn't needed, because nothing is misconfigured. Claude Tag, the product that puts Claude in Slack channels and direct messages, performs certain joins with its own `channels:join` permission. Slack therefore records the join as the Claude app's action and shows no inviter. If a member caused the join by selecting **Add to channel** or **Approve and post** in a direct message with Claude, that selection isn't visible in Slack's log. A join caused by an admin's auto-join channel pattern is recorded the same way.

If Priya wants future entries to carry a person's name, she can ask members to add Claude with `/invite @Claude`, which Slack records as the inviting member's action.